A newly licensed advisor inherits a retired couple's accounts and wants a plain verdict on whether the portfolio is right for them. The portfolio-rebalance-review skill in Anthropic's Claude for Financial Advisors plugin does not supply one. It makes no suitability or legal determination, and it tells Claude never to state that a portfolio is or isn't suitable.

What it provides is the material for the advisor's own judgment: drift (how far the allocation sits from its targets), tax impact, and what each proposed change addresses. The advisor weighs those.

The boundary shapes the wording of the whole review. Because the skill makes no suitability call, every risk and drift figure is stated as within or outside a reference, such as the client's IPS (investment policy statement) or a model portfolio. No figure is labeled good or bad.